**Can I repoint a Claude Tag channel resource at another Slack channel? I figured changing `slack` is an in-place update.**

It is a replacement, and it touches both channels. On `anthropic_beta_claude_tag_slack_channel`, the `slack` argument holds Slack's workspace and channel IDs, and changing it replaces the resource.

The old channel is removed from Claude Tag, with no way to undo that. If the new channel is already set up in Claude Tag, the apply acts like any first apply and clears whichever of `enabled`, `instructions`, `model`, `environment_id` and `guest_policy` you left out of `settings`. Declare the values that the new channel should keep. Claude Tag's API is in beta and restricted to Claude Enterprise organizations.